Claude's text editor tool, which lets Claude view, create and edit text files, has stable status on every one of these platforms: the Claude API, Amazon Bedrock, Amazon Bedrock (bedrock-runtime), Claude Platform on AWS, Claude Models on Google Cloud in both the Anthropic managed and Google managed forms, and Microsoft Foundry.